A mentor's alignment check sits between two blocks of work in the first month of planning a research project. Before it, the researcher completes the foundation, Skills 1-4. Afterward, the researcher revises the work if major changes turn out to be needed and finishes execution planning, Skills 5-8, which end in an integrated project plan. This ordering is recommended by the Meta-Framework, Skill 9 of the scientific-problem-selection skill, found in the bio-research plugin of Anthropic's knowledge-work-plugins repository.